The "APIs vs MCP Routing" guide in the partner-built Zoom plugin for Claude gives one example request for each of its three routes. "Create meetings nightly and sync metrics to BI" goes to the `zoom-rest-api` skill. "Let my assistant search meeting content and fetch transcripts" goes to the `zoom-mcp` skill, which works through MCP (Model Context Protocol). "Automate meeting lifecycle, then let agents answer questions from summaries" goes to `zoom-rest-api` plus `zoom-mcp`.